**Design Note: Who Makes the Decisions in a Financial Prompt to Claude**

Every financial analysis involves choices about which data to gather and which method to apply. A prompt either makes those choices or leaves them to Claude. This note describes two ways for the analyst to keep them: specifying scope for retrieval tasks and reviewing a plan for methodological ones.

**Retrieval: specify the scope directly.** "Pull all financial data for Tesla, Ford, and GM" makes no selection, so Claude could return thousands of data points, including metrics unrelated to the question. The analyst can settle the metrics, the period and the purpose in one sentence:

> For Tesla (TSLA), Ford (F), and GM, retrieve only automotive revenue and gross margins for the last 4 quarters to compare operational efficiency

**Valuation: have Claude propose, then review.** "Do a complete valuation analysis of Netflix" is open-ended and leaves too many decisions to Claude. The result may not match the requirements or may rest on inappropriate assumptions. A plan-first prompt names the method, here discounted cash flow (DCF), and holds execution until the analyst has looked:

> Create a plan for valuing Netflix (NFLX) using DCF methodology. List the data you'll need, calculations you'll perform, and assumptions you'll make. Let me review before you proceed.

**What the review covers.** With the plan in hand, the analyst can do four things:

- check which data sources Claude intends to use,
- verify that the key assumptions are reasonable,
- identify components that are missing,
- adjust the approach before detailed calculations begin.

Issues caught at this stage are often ones that would be costly to fix after the analysis is complete.